Dispatchers at a courier firm get the same red "request failed" banner whether the problem lies with the uploaded manifest instructions or with a bug elsewhere in the call. The developer wants a specific message for the first case, and wants real bugs to keep surfacing.

The manifest instructions are a custom Agent Skill, and the Anthropic Python SDK lets the handler separate the cases. Catch `anthropic.BadRequestError` around `client.messages.create(...)`, look for `"skill"` in the error text, and re-raise everything else:

```python
client = anthropic.Anthropic()

try:
    response = client.messages.create(
        model="claude-opus-5-6",
        max_tokens=4096,
        container={
            "skills": [
                {
                    "type": "custom",
                    "skill_id": "skill_01AbCdEfGhIjKlMnOpQrStUv",
                    "version": "latest",
                }
            ]
        },
        messages=[{"role": "user", "content": "Prepare today's manifest"}],
        tools=[{"type": "code_execution_20250825", "name": "code_execution"}],
    )
except anthropic.BadRequestError as e:
    if "skill" in str(e):
        print(f"Skill error: {e}")
    else:
        raise
```

The `if` branch is where the dispatcher-facing message belongs. The bare `raise` passes unrelated bad requests up the stack unchanged.